`ui-toolkit/web` is a skill in the partner-built Zoom plugin for Claude, kept in the anthropics/knowledge-work-plugins repository on GitHub. It is a reference skill for the Zoom Video SDK UI Toolkit. Its description says to use it after routing to a web video workflow, when prebuilt React UI is wanted instead of a fully custom Video SDK interface. The frontmatter marks it as not user-invocable and lists trigger phrases, some of which are shown here:

```yaml
name: ui-toolkit/web
user-invocable: false
triggers:
  - "ui toolkit"
  - "zoom ui"
  - "prebuilt video ui"
  - "video conferencing ui"
  - "uitoolkit"
```